**No retry logic needed around streams, right?**

*A teammate says the SDK takes care of transient failures, so we left our streaming code bare. It's Rust against the Claude API, using `create_stream`. Safe assumption?*

That assumption breaks once the stream is underway. The Claude API Rust SDK doesn't retry a stream after it starts, so a failure partway through lands in your application rather than triggering another attempt. If your loop prints text as it arrives, part of the reply may already be on screen by then. An API error in the middle of a stream is reported as `anthropic::StreamError::Event`, which has a `kind()` method. Whether to send the request again is something your own code has to decide and implement.